Three conditions together can make a rolled-back deployment of self-hosted Claude Managed Agents stall: the release that you return to is 0.18.0 or older, the deployment runs behind PgBouncer at version 1.26 or newer, and PgBouncer is in transaction mode. When all three hold, the step to add to the rollback is taking PgBouncer out of transaction mode.